**Anthropic's first-party (1P) API and PHI**

The first-party (1P) API from Anthropic can be used with protected health information (PHI) after two steps. First, the organization's Primary Owner signs a Business Associate Agreement (BAA). Then the Primary Owner reaches out to the organization's Anthropic contact or the Sales team to get this use turned on. Coverage does not extend to every API feature, and Anthropic's HIPAA-ready offering Implementation Guide gives the full list of eligible and non-eligible features.